The inventory tool at a conference organizer counts fewer claude.ai projects than staff created. Projects prepared for next year's events, which nobody has opened yet, never appear in the spend or activity lists that the tool reads.

List projects in the Compliance API fills the gap. It lists every project, including deleted classic projects and projects that nobody has used, with each ID in `id`. It requires the Compliance API turned on and the `read:compliance_user_data` scope.

That scope is broad: a key that has it can read every chat, file, and project in the organization. Keep it on a separate key, not on the key that sets project tags. The tool therefore uses two keys, one to call List projects and collect `id` values, and another to send those IDs to Claude Platform's project tag endpoints (beta, header `ce-project-tags-2026-10-09`).